After reading a Zoom blog post, the manager of a bicycle retailer's support desk asks her developer to switch on call summaries and quality reviews "since the transcription service already does them." The developer cannot find matching endpoints.

The Scribe skill in the Zoom plugin for Claude explains the gap. It says that some Zoom AI Services and Scribe blog material frames Scribe, Zoom's file/storage transcription service, inside broader voice-insights workflows. Its examples are post-call summaries, ticket enrichment, compliance logging, searchable archives, customer-support QA pipelines, and sentiment- or keyword-driven downstream analytics.

The skill accepts these as valid architectural use cases, but says they do not expand the currently documented Scribe endpoint surface. The manager's summaries and reviews are a reasonable system to build, with Scribe producing the transcripts and the retailer's own downstream pipeline doing the rest.